**Authentication requirement: Always required**

**Authentication requirement** is a setting on a connector's listing, and it must be **Always required** for sign-up with Claude from a connector, a beta feature that offers new users **Continue with Claude**. The connector must also be a remote connector. One more condition concerns the connection flow: Claude can't show any form before the connector connects. A region picker and a field for a server URL are both examples of such a form.